# Worked example: loading a spreadsheet of tag values

Ines has a spreadsheet of values to load for project tags, a beta feature of the Claude Admin API that needs the beta header `ce-project-tags-2026-10-09` on each request. A tag key is the name of a tag. Some keys accept only values on their list, and others take any value. Her import produces five different `400` errors, each named in `error.details.error_code`.

**Row 4, `unknown_tag_key`.** The sheet says `cost-center`, but listing the organization's tag keys shows `cost_center`. A name in `tags` has to match a `key` exactly, so she corrects the sheet.

**Row 9, `invalid_tag_value`.** The value breaks one of the rules for values. She rewrites it to follow them.

**Row 15, `tag_value_not_on_list`.** The key `cost_center` is list-only, and this value isn't active on its list. The value is new, so adding it solves the problem. Had it been archived, she would have needed an owner to restore it.

**Row 22, `tag_key_not_list`.** Encouraged by row 15, Ines tries adding a value to the key `notes`. That key takes any value, so its values can't be listed or added to. She skips the add step and sets the value straight on the project.

**Row 31, `too_many_listed_tag_values`.** Several additions later, the `cost_center` list reaches its limit on active values. Ines asks an owner to archive values in claude.ai that nobody uses anymore, then resumes from this row.

Her revised import lists the tag keys first and attempts an add only for keys that are restricted to a list.